Forecast workbooks at Leila's manufacturing company are large and linked together. As head of planning, she wants every analyst to approve the Claude Office add-in's changes before they happen, yet several have already switched to a mode that applies edits without asking.

The add-in has permission modes named "Ask before edits", "Accept all edits" and "Skip all permissions". Her administrator can hold everyone in the first by adding one slug to `disabled_features`, the manifest's list of locked features:

```bash
disabled_features='permission_mode.accept_all_edits'
```

With it listed, "Accept all edits" and "Skip all permissions" can't be turned on, and users already in either mode are moved back to "Ask before edits". One thing stays as it was: "Always allow" choices for connectors (MCP servers) are unaffected.